`Parameters` belongs to `rmcp`, the Rust SDK for the Model Context Protocol (MCP), and lives in `rmcp::handler::server::wrapper`. Its job is to unwrap the arguments that a client sends to a tool. In MCP, a tool is a function that the LLM can call with user approval. The Rust weather server in the MCP tutorial imports `Parameters` at the top of `src/main.rs`.

```rust
use rmcp::handler::server::wrapper::Parameters;
```